According to the saas-msa-review skill in Anthropic's commercial-legal plugin (claude-for-legal repository), uptime and SLA (service level agreement) terms matter only if the business actually depends on the service being up. For a nice-to-have tool, Claude skips the category. Otherwise it checks the uptime commitment, the measurement period (monthly, quarterly, annual), the remedy (how service credits are calculated, whether they are capped, whether they are the sole remedy), scheduled maintenance exclusions, and how credit-as-sole-remedy interacts with the liability cap.